Tired of quitting and relaunching Claude Desktop for every spacing tweak, a UI contractor wants to style his chat panel in a browser.

The build-mcp-app skill in Anthropic's mcp-server-dev plugin offers a dev loop for widgets, an MCP app's in-chat components. A plain GET route serves the widget HTML, replacing the `/*__EXT_APPS_BUNDLE__*/` placeholder with a fake `globalThis.ExtApps` shim. Its `connect()` fires `ontoolresult`, the handler that receives tool results, from a `payload` query parameter:

```ts
app.get("/widget-preview", (_req, res) => {
  const shim = `globalThis.ExtApps={applyHostStyleVariables:()=>{},App:class{
    constructor(){this.h={}} ontoolresult;onhostcontextchanged;
    async connect(){const p=new URLSearchParams(location.search).get("payload");
      if(p)this.ontoolresult?.({content:[{type:"text",text:p}]});}
    getHostContext(){return{theme:"light"}}
    sendMessage(m){console.log("sendMessage",m)} updateModelContext(){}
    callServerTool(){return Promise.resolve({content:[]})} openLink(){} downloadFile(){}
  }};`;
  res.type("html").send(widgetHtml.replace("/*__EXT_APPS_BUNDLE__*/", shim));
});
```

He opens `http://localhost:3000/widget-preview?payload={"rows":[...]}` in a normal browser tab, with his own rows, and iterates with ordinary devtools.